# How to Run a Competitive Brief with the Product-Management Plugin

These steps use the competitive-brief skill from the product-management plugin in Anthropic's anthropics/knowledge-work-plugins repository on GitHub.

**1. Invoke the skill.** Type `/competitive-brief` followed by a competitor or a feature area. The brief can cover one competitor, several, or a feature area compared across competitors.

**2. Answer three scoping questions.** The skill tells Claude to ask which competitor or competitors, or which feature area, to analyze. It then asks for the focus: full product comparison, specific feature area, pricing/packaging, go-to-market, or positioning. The third question is what decision the brief will inform: product strategy, sales enablement, investor/board materials, or feature prioritization.

**3. Let the web research run.** Claude is directed to search product pages and feature lists, pricing pages and packaging, recent product launches, blog posts and changelogs, press coverage and analyst reports, customer reviews and ratings (G2, Capterra, TrustRadius), job postings as a signal of strategic direction, and social media and community discussions.

**4. Check which tools are connected.** Two searches are conditional. With a knowledge base connected, the skill has Claude look for existing competitive analysis documents, win/loss reports or sales battle cards, and prior competitive research. With a chat tool connected, it has Claude look for competitive mentions in sales or product channels and recent deal feedback involving competitors.

**5. Pick a follow-up.** Once the brief is generated, Claude is told to ask whether you want to go deeper on any section. It is also told to offer a one-page summary for executives, sales battle cards for competitive deals, a "how to win against [competitor]" guide, and a monitoring plan for competitive moves.